An empty list of tool results is the signal that a Go program exchanging tool calls with Claude can stop. In the Anthropic Go SDK, every round calls `client.Messages.New` with `Tools` set, adds `message.ToParam()` to the history, and fills `toolResults`, a `[]anthropic.ContentBlockParamUnion`, with a result for each `anthropic.ToolUseBlock`. The round ends like this:

```go
if len(toolResults) == 0 {
	break
}
messages = append(messages, anthropic.NewUserMessage(toolResults...))
```

Otherwise the results travel together in a single user message and another request follows. This pattern is the SDK's tool-calling loop.